Removing a recurring task takes its run history with it: every session started by the task's runs is deleted along with the task. The deletion leaves no event in the Activity Feed, which likewise omits the task's creation and edits, and an organization's tasks cannot be listed from any endpoint. These Compliance API limits apply to Cowork scheduled tasks and to Claude Code cloud scheduled tasks.